**Rating how severe an adverse event is, from 1 to 5**

Death related to an adverse event sits at Grade 5, and a life-threatening event needing urgent intervention sits at Grade 4. Below them, a medically significant event with hospitalization or disability that limits self-care activities of daily living (ADL) is Grade 3, severe. An event limiting instrumental ADL with minimal intervention indicated is Grade 2, moderate, and an asymptomatic or mild event needing no intervention is Grade 1. Anthropic's clinical-trial-protocol skill (anthropics/healthcare repository) tells Claude to use this scale, CTCAE v5.0, short for Common Terminology Criteria for Adverse Events.